**Q: Writing the branch logic for a tool-enabled bot on the Claude Messages API. Which field says whether to run a function or show the reply to the user?**

Branch on `stop_reason`. The value `"tool_use"` means Claude is waiting for a tool result, so your code should run the tool and send its output back. The value `"end_turn"` means the content is natural language meant for the user. In Anthropic's single-tool calendar example on `claude-opus-5-6`, the first response stops with `tool_use`, and the follow-up response, returned once the result has been sent, stops with `end_turn`.

In Python, where `response` is the return value of `client.messages.create`:

```python
if response.stop_reason == "tool_use":
    tool_use = next(block for block in response.content if block.type == "tool_use")
    print(tool_use.name, tool_use.input)  # run this tool next
elif response.stop_reason == "end_turn":
    final_text = next(block for block in response.content if block.type == "text")
    print(final_text.text)
```